**Where does my port-forward fit in the upgrade order?** *I reach our self-hosted Claude Managed Agents server from a laptop using `kubectl port-forward`, and I don't want to skip something before testing.*

It comes last among the steps that start the new release on Kubernetes. The sequence is:

1. Confirm that `pg_stat_activity` shows no long-running query or transaction.
2. Upgrade the server chart.
3. After that succeeds, upgrade the sandbox chart for each environment.
4. Restart your `kubectl port-forward` command.

With the forward restarted, move on to checking the result by starting a session and asking the agent to run a command. Step 4 applies only to people who connect through `kubectl port-forward`, so anyone reaching the server another way can skip it.